**Q: Where do I put an Agent Skill so VS Code finds it?**

Put it under `.agents/skills/` in your project. That is the directory where VS Code looks for Agent Skills by default.

An Agent Skill is a folder containing a `SKILL.md` file, so each skill gets its own folder inside that directory. For a skill named `roll-dice`, create the file here:

```
.agents/skills/roll-dice/SKILL.md
```

The path is relative to your project root. The folder is called `roll-dice` because the `name` field inside `SKILL.md` must match the folder name. To confirm that the location is right, open the GitHub Copilot Chat panel, select **Agent** mode and type `/skills`. The `roll-dice` skill should appear in the list.